**Subagent results plus fact-checking: two separate pipelines?**

One is enough. In the Python orchestration-mode example for the Claude API, `run_workflow` handles the Workflow tool (which fans subtasks out to parallel subagents) by running two waves on a single thread pool:

```python
with concurrent.futures.ThreadPoolExecutor(max_workers=MAX_CONCURRENT) as pool:
    results = list(pool.map(run_one, subtasks))
    verify_prompts = [
        verify_prompt_for(task, result) for task, result in zip(subtasks, results)
    ]
    verdicts = list(pool.map(run_one, verify_prompts))
```

The first wave yields the results, and the second yields one verdict per result. `verify_prompt_for` builds the prompt asking a verifier to refute a result. Both waves call `run_one`, which runs a subagent through the journal, a local JSON file of results keyed by the SHA-256 of the prompt. Completed verifications are therefore reused on a rerun, like completed subtasks.